**Code review: reusing a Claude Code trigger check with a different agent client**

*The change.* A teammate is testing whether an Agent Skill's description causes the agent to invoke the skill. The skill will run in an agent client other than Claude Code, but the Bash eval script still contains this function:

```bash
check_triggered() {
  local query="$1"
  claude -p "$query" --output-format json 2>/dev/null \
 | jq -e --arg skill "$SKILL_NAME" \
      'any(.messages[].content[]; .type == "tool_use" and .name == "Skill" and .input.skill == $skill)' \
      > /dev/null 2>&1
}
```

*Comment 1: the detection is specific to Claude Code.* The function runs `claude -p` with `--output-format json` and looks for a `tool_use` entry named `Skill` whose `input.skill` equals `$SKILL_NAME`. For another client, replace both the `claude` invocation and the detection logic. Preserve the contract that the rest of the script relies on: return 0 when the skill was invoked and 1 otherwise.

*Comment 2: detect the right event.* The replacement should answer one question, which is whether the agent loaded the skill's `SKILL.md`. If it did, the skill triggered. If the agent proceeded without consulting the skill, it did not trigger. Most clients expose this through execution logs, tool call histories or verbose output, so check the client's own documentation for what it offers.

*Comment 3: confirm the skill is installed.* The test consists of running every eval query through the agent with the skill installed and observing whether it gets invoked. That only works when the skill is registered and discoverable. Clients handle registration differently, for example through a skills directory, a configuration file or a CLI flag, so verify the setup for this client before reading anything into the results.